**`strict` and `tool_choice`: two function calling differences with Claude**

`strict` and `tool_choice` behave differently from OpenAI when function calling goes through the Claude API's OpenAI SDK compatibility layer. `strict` is ignored, so the JSON of a tool call is not guaranteed to follow the schema that was supplied. Schema enforcement comes from the native Claude API with structured outputs. `tool_choice` is a problem on some models when it forces a call: `"required"` or a named function returns a 400 error there, and `"auto"` is the value to use instead.